At a travel company, a developer notices that her flight, hotel and car agents never talk to one another. Every message goes up to one coordinating agent and back down, and that coordinator has become a choke point.

An emerging alternative appears in Anthropic's "Building Effective AI Agents" guide: the network, or peer-to-peer, architecture. It removes hierarchical bottlenecks through many-to-many communication, in which any agent can communicate directly with any other agent. In her case, the flight agent could address the hotel agent without passing through a supervisor, the agent that directs the others in a hierarchy.

The guide cites early benchmarking showing that "swarm architecture slightly outperforms supervisor architecture across the board", and attributes this to agents collaborating directly without supervisory translation layers. The evidence is early, the stated margin is slight, and the pattern is listed among emerging ones.